# Comparing cloud platforms for end customer ZDR applications

A vendor whose end customers apply to Anthropic for zero data retention (ZDR) has extra preparation when it serves Claude through a cloud platform. This comparison covers Claude Models on Google Cloud (Google managed), Amazon Bedrock and Microsoft Foundry.

## What differs

| Platform | Linking requirement |
|---|---|
| Claude Models on Google Cloud (Google managed) | Linked Google Cloud projects, which the vendor can't unlink itself |
| Amazon Bedrock | Linked AWS accounts, which the vendor can't unlink itself |
| Microsoft Foundry | The vendor asks its account team to link its Foundry organization |

One further rule is specific to Claude Models on Google Cloud (Google managed): a project that handles requests for unapproved end customers must not have ZDR on.

## What the platforms share

Timing is the same everywhere. The vendor gets in touch with its Anthropic account team before an admin accepts the Platform Zero Data Retention terms, as the team might have access to set up beforehand.

The application machinery also stays in one place. A user profile represents an end customer, and an enrollment link lets that customer apply in the Verification Portal. Both are created from an organization on the Claude API, whichever cloud carries the traffic.

Scope needs attention on all three platforms. ZDR can cover a whole account, project, or subscription, while Anthropic's approval determines which end customers may use it. The account team is the party to ask about how approved traffic should be sent.